Preventing a model switch that a user or client asked for in Claude Code takes a hook (an automatically executed, user-defined handler) that runs before the switch is applied; that event is `PreModelSwitch`. Noticing that the session's model has already changed, including changes Claude Code makes by itself like restoring the model on resuming a session, is the role of a second event, `PostModelSwitch`.